**Is it safe to scale the thinking budget turn by turn?**

*My plan is a small `budget_tokens` for easy follow-ups and a large one for tough questions in the same chat. It's just a generation setting, so prompt caching shouldn't care, right?*

Caching does care. With extended thinking on the Claude API, the `budget_tokens` value forms part of the cached prompt. Send 2,000 on one turn and 10,000 on the next, and the cached messages miss. The symptom is cache hits dropping to zero.

Choose one budget when the conversation starts and reuse that value on every request in it:

```json
{
  "thinking": {
    "type": "enabled",
    "budget_tokens": 6000
  }
}
```

Keeping `budget_tokens` constant for the whole conversation avoids this cause of cache misses.